**Typed input in, text block out**

When Claude calls a tool through the Anthropic Go SDK's beta tool runner, the Go function behind it gets a context and a struct holding the arguments. A train schedule tool can use `input.Station` directly. Its textual answer travels back as a pointer to a text block placed in a union value, paired with an error:

```go
func nextTrain(ctx context.Context, input TrainInput) (anthropic.BetaToolResultBlockParamContentUnion, error) {
    return anthropic.BetaToolResultBlockParamContentUnion{
        OfText: &anthropic.BetaTextBlockParam{
            Text: fmt.Sprintf("The next train leaves %s at 09:15", input.Station),
        },
    }, nil
}
```

The union is `anthropic.BetaToolResultBlockParamContentUnion`, and its field for text is `OfText`.